`srt-proxy`, the standalone HTTP proxy of Anthropic's Sandbox Runtime, keeps a 64 MiB budget for the request bodies it holds at once for the decider, the separate process that rules on each request. Each body is counted at its Content-Length, or otherwise at `max`, the size limit on the body the decider sees. If a `need_body` (the decider's request to see a body) would push the total past the budget, the proxy refuses it with 503 `decider_unavailable`. It does not queue it.